A network technician wants a sandboxed test script to reach a machine by its numeric IPv6 address on port 443. He types the address, adds a colon and the port as he would for a hostname, and the entry is rejected.

In `network.allowedDomains`, Anthropic Sandbox Runtime (srt) requires IPv6 literals to be bracketed, RFC 3986-style. An unbracketed entry with multiple colons is rejected as ambiguous, because a string such as `2001:db8::1:443` is itself a valid address. Nothing in it shows whether the last group is a port or part of the address. Brackets settle the question:

```json
{
  "network": {
    "allowedDomains": ["[::1]", "[2001:db8::1]:443"],
    "deniedDomains": []
  }
}
```

The entry `[::1]` has no port and so matches any port, while `[2001:db8::1]:443` is restricted to destination port 443.